**Created time** earlier than your first deploy for this bucket means you must also read `BucketName` on the CloudFormation stack's **Outputs** tab. This matters in Enterprise Frontier Safeguards (beta) Amazon S3 setup after you changed `RoleDigest` in the **Connect storage** dialog's command and **Test setup** couldn't assume the verify role. If the older, successfully deployed stack shows another bucket, leave it alone and run the dialog's command for this bucket. If it shows this bucket, your deploy changed another bucket's stack: run nothing more, and contact your Anthropic account team at once.